**Troubleshooting: "I can't find the work I started in Claude Code"**

**Symptom.** You started parallel work in Claude Code, ran a status command, and did not see what you expected.

**Likely cause.** Each approach to parallel work has its own way of checking in, and the command you ran may belong to a different approach from the one you used.

**Fix.** Recall how the work began, then use the matching entry point.

- If you handed tasks off to background sessions, run `claude agents`. It opens agent view, a research preview, where a single screen shows every session, the state it is in, and which sessions need your input.
- If Claude launched a dynamic workflow, meaning a script that runs many subagents and cross-checks their results, run `/workflows`. For each run you see its phase and the number of agents that have finished. Completed runs are listed alongside running ones, so a run that ended while you were away can be found there.
- If the work is a named subagent running in the background of the current session, type `@` and the first letter of its name. A subagent is a worker that performs a side task inside a session and returns a summary.
- If you only know that something is running in the background of the session you are in, run `/tasks`.

**Example.** A developer dispatches three background sessions and later types `/workflows` to find them. That command reports on dynamic workflow runs, and these are sessions, so `claude agents` is the right call.

**Alternative.** The Claude Code desktop app provides a desktop view of all your parallel sessions.